`IChatMsgInfoBuilder` is the chat message builder in Zoom's Windows Meeting SDK, and the chat example in the partner-built Zoom plugin (part of Anthropic's knowledge-work-plugins GitHub repository) documents its four core setters. `SetContent(const zchar_t*)` sets the message text. `SetReceiver(unsigned int)` sets the recipient, with 0 meaning everyone. `SetMessageType(SDKChatMessageType)` sets the kind of message: all, individual or waiting room. `SetThreadId(const zchar_t*)` sets the thread ID when the message is a reply.

```cpp
IChatMsgInfoBuilder* builder = g_chatController->GetChatMessageBuilder();
builder->SetContent(message);
builder->SetReceiver(0);  // 0 = everyone
builder->SetMessageType(SDKChatMessageType_To_All);
```